**Linking fails at the very last step**

Your new app uses Linked billing, the Claude Platform beta, and bills only with the operator service account's credential. A customer approves, your back end trades the one-time code for a connection to the customer's organization, and the response is `unauthorized_client`. Check whether you skipped a setting that seemed irrelevant to your billing method but that all new apps need: the default workspace.